**Interactive inputs in Claude are optional**

Interactive inputs are the clickable or tappable options, such as multiple choice questions, multi-select lists and ranking interfaces, that Claude may show at the bottom of the chat in the Claude apps when it needs more information. Using them is not required. A user who prefers to answer in their own words can type a response in the chat as usual.